**Locking down JavaScript in a Node agent**

Tomás maintains a Node application that helps a warehouse team reconcile orders across several Model Context Protocol (MCP) servers. He has been running JavaScript written by the model directly inside his own process, and he wants those scripts confined to an environment where he can switch every permission off.

He needs a sandbox for MCP programmatic tool calling, the pattern in which the model writes code that calls tools instead of calling them one at a time. For JavaScript, the example runtimes are Deno and `isolated-vm`, whose host language is Rust, Node or CLI. They are V8-based runtimes with fine-grained permissions, and Tomás can disable all permissions for full lockdown. The script still reaches MCP tools, because the host injects function stubs and intercepts the calls over an in-process or stdio channel.

Both runtimes are examples rather than endorsements, so he should assess their maturity himself.